**Timeline: from setup to follow-up with Claude for Financial Advisors**

The skills in the Claude for Financial Advisors plugin for Claude Cowork can be arranged along the life of a client relationship. This ordering is one illustration of where each skill fits.

**Setup: onboarding.** A new user is welcomed and set up by this skill. It learns about the advisor's firm, tech stack and day-to-day pain points, and guides the advisor through connecting their tools.

**A prospect appears: prospect-intake.** Intake can begin whether or not the prospect's files are in hand. Naming a new prospect and attaching no documents is a normal way to start, since Step 1 of the skill searches the connected tools.

**Ahead of a review: pre-meeting.** Given a household name or email and a timeframe, this skill prepares a complete client review meeting prep document. The review can be quarterly, annual or ad hoc.

**When estate and tax topics are on the agenda: estate-and-tax-brief.** The result is a meeting-ready estate and tax brief for a household. It opens with what was discussed and actioned since the last meeting, as recorded in the firm's CRM (Wealthbox, Redtail or Salesforce), and it pulls in the estate plan.

**Once the meeting is over: post-meeting.** This skill takes a meeting from the meeting-intelligence tool or the CRM, for example Zocks or Wealthbox, and turns it into next-best-action follow-up for the advisor. No drafting is required.